**Q: The model loaded a skill from an MCP server, then tried to open `scripts/extract.py` with the normal file tool and found nothing. What am I missing?**

An MCP-served skill has no local files, so the ordinary file-read tool has nothing to open. The non-normative host sketch in SEP-2640 (MCP Skills Extension, created 2026-04-23) handles this by giving the model a general-purpose `read_resource` tool with two required strings, `server` and `uri`. It reads any MCP resource, so it is useful beyond skills too.

```json
{
  "name": "read_resource",
  "description": "Read an MCP resource from a connected server.",
  "inputSchema": {
    "type": "object",
    "properties": {
      "server": {
        "type": "string",
        "description": "Name of the connected MCP server"
      },
      "uri": { "type": "string", "description": "The resource URI" }
    },
    "required": ["server", "uri"]
  }
}
```